**Going past roughly 21k output tokens from Python**

A script built on the Anthropic Python SDK has two options when it asks Claude for a very long reply. It can remain non-streaming and request a figure under roughly 21k tokens, such as 20000. Or it can ask for more, in which case the SDK requires the request to be streamed. The setting that decides between them is `max_tokens`. The non-streaming option looks like this:

```python
response = client.beta.messages.create(
    model="claude-opus-5-6",
    messages=[{"role": "user", "content": "Write a detailed history of chess."}],
    max_tokens=20000,
)
```